**My prompt has raw competitor notes plus a sample report for Claude to imitate. How do I keep the material to analyze apart from the format to copy?**

Give each one its own labeled place. In Anthropic's market-intelligence example, the input sits in a `<data>` tag, where `{{DATA}}` is a placeholder for your real competitor information. The sample comes afterward under its own lead-in line, and the request ends the prompt:

```text
As a Market Intelligence AI, your task is to analyze data about our competitors. Here is our competitor data:
<data>
{{DATA}}
</data>

Output following this example format:

<competitor>
  ...sample fields...
</competitor>

Now, analyze AcmeGiant and AcmeDataCo using this format.
```

That closing sentence names the companies to cover and points back to the sample as the layout to use.